A data analyst is building a spreadsheet model on top of her company's reconciliation export and has to know which fields she can draw on. The TRES Finance Ledger Reconciliation report holds 57 columns in its raw_data, according to the tres-report-advisor report catalog in the TRES Finance plugin for Claude Code.

For identifying rows she has Balance ID, Wallet Name/Address, Asset Name/Symbol and Platform. Balances appear as Open/Close Running Balance, Open/Close Historical Balance and Open/Close Reversed Balance, each marked (T/$). Movements are covered by Inflow/Outflow/Fees (T/$), and results by Realized Gains ($), Unrealized Gains ($) and Slippage (T/$). Check columns, Has Price? and Unit Prices complete the key columns that the catalog names. These are the key fields rather than a full list of all 57.